An IT lead at a company on Claude's Team plan hears that staff want a browser extension that acts on web pages. She needs to know whether she can decide this for everyone, and whether she can keep it off certain sites.

On Team and Enterprise plans, admins control Claude in Chrome for the organization. They turn the extension on or off org-wide, so the decision does not rest with each employee. They also set site allowlists and blocklists: an allowlist names sites where the extension may work, and a blocklist names sites where it may not. She can enable Claude in Chrome for the whole company and then use these lists to shape where it operates.